# Where Claude Platform credentials are created

A Developer API key is the secret that an application sends with each request to call Claude. Developers who want to automate everything often ask which interface produces one. The answer differs for keys, for service accounts, and for Claude Platform on AWS.

**Developer API keys come from the Claude Console.** To obtain one, create it on the API keys page at `platform.claude.com/keys/api-keys`.

**The Admin API manages keys but doesn't reveal them.** Organization admins can automate key management with endpoints such as List API Keys and Retrieve API Key. What these endpoints show of a key's secret is a partly hidden hint; the secret itself is never in the response. An admin who calls Retrieve API Key hoping to copy a usable credential into a deployment won't find one there, and has to create a key in the Console instead.

**Service accounts come from an organization admin.** A service account key acts as a service account, which suits shared or unattended workloads that have to use a key. When a new service account is needed, an organization admin creates it on the Service accounts page of the Claude Console (`platform.claude.com/keys/service-accounts`). The same admin adds it to the workspace.

**Claude Platform on AWS has separate keys.** It uses keys of its own, and you create them in the AWS Console.

| You need | Where it comes from |
|---|---|
| A Developer API key | API keys page, Claude Console |
| A new service account | Service accounts page, Claude Console, by an organization admin |
| A key for Claude Platform on AWS | AWS Console |